Mei maintains an open source charting library. A contributor sent a pull request from their fork, and Mei opened a draft of her own the same day. Claude reviewed neither, though it normally comments on new pull requests in that repository.

This is expected with Code Review, the managed service that a Claude organization turns on for GitHub repositories. Automatic reviews skip draft pull requests and pull requests from forks. Both need a review requested with a comment command, so Mei posts a new top-level comment on each:

```text
@claude review
```

The command runs on a draft, so she gets feedback before marking it ready. For the fork, she needs write access to the base repository, and she comments `@claude review` each time she wants a review, even after using `@claude review always`.